To find out why a single task passed or failed, a reader of the Claude Cookbook "Tool evaluation" report (notebook dated September 10, 2025) looks at that task's own block. There the expected and actual answers appear next to the prompt, with ✅ or ❌, the time taken, and tool call metrics serialized by `json.dumps`. The agent's summary and tool feedback follow, replaced by "N/A" if the agent supplied none. The Python template behind each block is `TASK_TEMPLATE`.

```python
TASK_TEMPLATE.format(
    prompt=task["prompt"],
    expected_response=task["response"],
    actual_response=result["actual"],
    correct_indicator="✅" if result["score"] else "❌",
    total_duration=result["total_duration"],
    tool_calls=json.dumps(result["tool_calls"], indent=2),
    summary=result["summary"] or "N/A",
    feedback=result["feedback"] or "N/A",
)
```